What a viewer takes from a design in 2 seconds can be probed with a few questions. Which element draws the eye first, and is it the correct one? What emotional reaction does the design produce? Is its purpose clear immediately? Anthropic's design-critique skill, in the Design plugin of the anthropics/knowledge-work-plugins repository, groups these under the first dimension of its framework, named First Impression.